`include_inherited` is an optional Boolean on the Anthropic Terraform provider's `anthropic_workspace_rate_limits` data source. When it is `true`, the data source also lists the limiter values that the workspace inherits from its organization, including groups that have no workspace-level override, and each value is marked by its `source` attribute. Without it, the `limits` list of each item contains only the limiter types that the workspace overrides.

```hcl
data "anthropic_workspace_rate_limits" "example" {
  workspace_id      = "<workspace ID>"
  include_inherited = true
}
```